# Design note: background work in Claude Code

Claude Code's `--bg` flag (long form `--background`) starts work in the background and returns immediately. A team that plans unattended jobs on a developer machine has three decisions to make.

**Session or plain command.** Not every job needs Claude. Adding `--exec` runs a shell command as a PTY-backed (pseudo-terminal) background job instead of starting a Claude session. A test run fits this shape, while an investigation calls for a real session:

```bash
claude --bg --exec 'pytest -x'
claude --bg "investigate the flaky test"
```

**Permission mode.** `--dangerously-skip-permissions` skips permission prompts and means the same as `--permission-mode bypassPermissions`. Background use adds a consequence. For a session started with `--bg`, the mode persists when the supervisor restarts the session, so a restart does not bring the prompts back. The team should choose this flag only for jobs where it accepts skipped prompts across restarts too.

**Log location.** `--debug-file <path>` sends Claude Code's debug logs to one specific file, and giving it turns debug mode on without a separate `--debug`. Where the environment sets `CLAUDE_CODE_DEBUG_LOGS_DIR`, the flag wins, so a path on the command line is where the logs will be found:

```bash
claude --debug-file /tmp/claude-debug.log
```